**If the customer accepts EFS terms, does the platform have to?**

*Asked by an operations manager:* Anthropic told us our customers will apply directly for Enterprise Frontier Safeguards (EFS). They accept terms on their side, and we accepted the zero data retention (ZDR) terms long ago. Nothing left for us to accept, surely?

*Answer:* One acceptance remains. A platform whose customers apply to Anthropic accepts the EFS terms itself when it sets up its organization, even if it already accepted the ZDR terms.

Your customer's acceptance is a separate step. They accept the EFS terms in the Verification Portal, and that, together with Anthropic's approval, is what turns the `storage`, `cmek` and `human_review_exemption` features on their user profile `active`.